Should a company offering Enterprise Frontier Safeguards (EFS) enable it on a busy workspace or shift the traffic to a fresh one? On Claude Platform, Claude Platform on AWS, and Claude Models on Google Cloud (Anthropic managed), the fresh workspace avoids a lasting gap. In the busy one, requests sent shortly after the switch may lack coverage for the entire time they're kept. The coverage in question comes from Access Transparency, the Compliance API record of Anthropic personnel's data access, which enabling EFS turns on.